`model` on a new create request is how a Claude message thread conversation moves to a fallback model and stays there. Message threads (beta, header `message-threads-2026-08-12`) store a Messages API conversation on the server, and each thread keeps one model. After a server-side fallback, read the model from the `fallback_message` entry in the response's `usage.iterations`, start a new thread with that model, and omit `fallbacks`:

```json
{
  "model": "<model in the fallback_message entry>",
  "thread": {"type": "create"}
}
```

The full `messages`, `system` and `tools` go on this request too.